**How do I take someone off as a channel manager in Claude Tag? Will that mess up their other permissions?**

It won't. In Claude Tag, the Claude app for Slack, a channel manager is someone assigned to configure Claude's setup for a particular channel. To remove one, open the channel's page under **Claude's access > Channels** in admin settings and select **Add managers**. The current managers appear at the top of the list, each with a check mark. Select the member you added directly, or the group you added, and it is removed.

The person keeps their access level and any other custom roles they hold. What changes is the channel's Configure page on claude.ai: the manager cards disappear for them.